Progressive disclosure, in Anthropic's guidance on agent design, means disclosing context through skills and disclosing tools through tool search. The agent sees short descriptions of its skills and tools, and each is fully loaded only when needed. Anthropic's October 22, 2026 article on folding subagents says this can often be more effective than an orchestrator-subagent design. It also prevents context bloat, which the article says removes the main reason teams previously split work across subagents.